**Is something padding my prompts?** *Same test file, not one character edited, yet Claude Haiku 5.5 counts noticeably more tokens than Claude Haiku 4.5 did.*

The difference is expected and comes from the tokenizer, the component that splits text into the tokens a model counts. Claude Haiku 5.5 uses the newer tokenizer that Claude 4.7 and later models share, and with it identical text comes to approximately 30 percent more tokens than on Claude Haiku 4.5.

A file that measured 20,000 tokens on Claude Haiku 4.5 would therefore come to about 26,000 on Claude Haiku 5.5. The 30 percent figure is approximate, so use it for estimates and re-measure your own content on the new model.